An IT administrator at a school district has been asked by the staff development office to add a course-building connection to Claude. His habit before installing anything is to find out exactly which actions it exposes, so he can tell the office what it can do.

The Articulate plugin for Claude, which connects Claude to Articulate for building interactive training, provides two tools, meaning named actions available through the plugin:

```
generate_course_outline
list_courses
```

These line up with the two key use cases on the plugin's marketplace listing. `generate_course_outline` corresponds to creating a training outline, which the user then opens and reviews in Articulate. `list_courses` corresponds to listing trainings. The administrator can report that these two are the tools the Articulate plugin lists.